Claude Sonnet 5.6 launched on December 21, 2026, at half the per-token price of Claude Opus 5.6, which came out the same day. The launch prices, in USD per MTok (million tokens), were:

| Model | Input | Output |
|---|---|---|
| Claude Sonnet 5.6 (`claude-sonnet-5-6`) | $2 | $10 |
| Claude Opus 5.6 (`claude-opus-5-6`) | $4 | $20 |

The two-to-one ratio held for input tokens and output tokens alike.